**Building with the Model Context Protocol: documentation and quickstart**

The Model Context Protocol (MCP) is open-source, which means anyone can adopt it to connect AI to applications. Anthropic's October 31, 2025 article on MCP points builders to two resources. The Model Context Protocol documentation walks through how to build with MCP, and the Model Context Protocol quickstart has working examples that developers can modify for their needs.